**Am I right that the `validate-commit.sh` hook in the `code-quality` sample plugin exits nonzero when linting fails?**

Yes. The script, which belongs to the standard example in Anthropic's plugin-dev plugin-structure skill, keeps a counter called `ISSUES` that goes up for each file whose linter fails. After the lint loop, a count above 0 makes it print a JSON `systemMessage` reading "Found $ISSUES code quality issues. Please fix before completing." and exit 1. With a count of 0, it announces success and exits 0:

```bash
if [[ $ISSUES -gt 0 ]]; then
  echo "{\"systemMessage\": \"Found $ISSUES code quality issues. Please fix before completing.\"}"
  exit 1
fi

echo '{"systemMessage": "Code quality checks passed. Ready to commit."}'
exit 0
```